A platform engineer routes her company's Claude Code traffic through an LLM gateway, a proxy that sits between Claude Code and the model provider (the upstream). The upstream rejects some newer request features, so she has started writing gateway code that catches each failure, edits the request and resends it.

Claude Code already does much of that work. When the upstream rejects certain capabilities, Claude Code can retry the request on its own with the rejected part removed or changed. The covered cases include the thinking type, mid-conversation system messages, thinking signatures, the advisor tool, effort and context management. Several of these retries require a minimum Claude Code version, and some rejections, such as one for the `strict` tool field, still reach the developer. Her main job is to forward the upstream's error bodies unmodified, because most of the retry logic matches on their wording.